**I'm brand new to Zoom Virtual Agent and I'm trying to get the web embed going with the Zoom plugin for Claude. Which variables belong to the embed side, and which one takes my API key?**

Your key goes in `ZVA_API_KEY`, which holds the Virtual Agent API key for the campaign SDK script. It is one of four variables that the virtual-agent skill of the partner-built Zoom plugin (in Anthropic's knowledge-work-plugins repository) lists under Web Embed Runtime in its environment-variables reference.

The other three are `ZVA_ENV` for the deployment region, `ZVA_CAMPAIGN_ID` for switching campaigns programmatically, and `ZVA_ENTRY_ID` for an entry ID path when campaign mode is not used. The reference marks those last two as optional.